# How to move history between Claude Desktop installs in a 3P deployment

In third-party (3P) deployments of Claude Desktop, the `claudeAiImport` settings govern bringing history into the app and taking it out. These steps use features released in August 2026.

**1. Have the administrator enable export.** Version 1.32352.0 (2026-08-17) added `claudeAiImport.exportEnabled`, which is off by default. Export appears only when it and `claudeAiImport.enabled` are both `true`.

**2. Export from the old computer.** Open Settings > Import & export. The export covers that computer's chats, Cowork tasks and Code sessions, packed as a zip that another install can import.

**3. Fetch claude.ai history if it is wanted.** Version 1.32885.1 (2026-08-18) added an option to sign in to claude.ai from inside the import wizard, which then fetches the data export. Nobody has to download the zip by hand.

**4. Confirm each imported session.** Since v1.30096.1 (2026-08-13), Claude does not continue an imported session for the first time until the user confirms once with Trust and resume. That release applied the confirmation to sessions imported before the update as well, so older imports ask too.

**5. Expect two styles of folder name on disk.** To make file paths less likely to exceed Windows path-length limits, v1.32352.0 gave new Cowork sessions much shorter folder names. Version 1.32885.1 shortened paths further by storing the Claude Code transcripts of new Cowork sessions under a short fixed folder name, which bundled Claude Code 2.1.234 supported. Existing sessions were left as they were on both occasions. Any tooling that matches the `local_` prefix should also match the new names.